**Our job that marks customers as ZDR-eligible sees 403s on some runs and an occasional 503. Should we retry both?**

Retry the `503`, which means Anthropic couldn't check your access. A `403` from `POST /v1/user_profiles/{id}` (beta `platform-efs-attestation-2026-11-05`) calls for investigation and has two possible causes. The credential may lack the required role, which is developer or higher. Alternatively, your organization can't mark end customers as eligible for zero data retention (ZDR). In that second case, check that the Platform Zero Data Retention terms have been accepted and that the credential belongs to the organization serving your end customers. Access can take a few minutes; ask your Anthropic account team if the error continues.